The `/draft-offer` skill in Anthropic's HR plugin closes with three tips, and the first is to include total compensation in the offer. Its stated reason is that "Candidates compare total compensation, not just base." The skill's output template reflects this with a Total First-Year Comp row at the bottom of its Compensation Package table, below base salary, equity and bonuses.